**Q: Writing hooks for a Claude Code self-hosted runner. Which session UUID variable do I read, `CLAUDE_RUNNER_SESSION_UUID` or `CLAUDE_CODE_REMOTE_SESSION_UUID`?**

Both are set. Claude Code 2.1.328 (November 19, 2026) changed the self-hosted runner so that `CLAUDE_RUNNER_SESSION_UUID` and `CLAUDE_CODE_REMOTE_SESSION_UUID` are each set in four places:

- the session itself
- its `checkout` hook
- its `post-session` hook
- its `spawn-runner` hook

On 2.1.328 or later, a script running in any of those places will find both variables present, whichever name it was written to read. Since this was a change in that release, don't rely on both being set on an earlier version; `claude --version` shows what is installed.